**Briefing: Claude's secure form for PINs and API keys**

On Dec 18, 2026, Anthropic's Claude changelog announced a new way to hand over short secrets during a browser task, meaning a task carried out in a web browser with Claude. Under the headline "You can now enter PINs and API keys in a secure form," the entry said that users can type these values into a secure form instead of pasting them into the chat.

Two kinds of value are named. One is a PIN, a personal identification number. The other is an API key, a string that identifies the caller to a programming interface.

The secure form works with three browsers:

- the built-in browser in Claude Cowork
- Claude in Chrome
- the cloud browser

The work is split between the person and the browser. The user types the PIN or API key into the secure form, and once that is done, the browser fills the value in on the page. The changelog puts the second step this way: "Once you've typed them in the form, the browser fills them in on the page."

The change is therefore about where the value is entered. Pasting a PIN or key into the conversation is replaced by typing it into the form, whichever of the three browsers is in use.